**`client.organization.academy.enrollments.list`** is the method in the Anthropic TypeScript SDK that lists an organization's Academy enrollments. It takes a single parameters object, written `{ ...params }`, and no positional ID. The call is sent as GET /v1/organizations/academy/enrollments, and its return type is `AcademyEnrollmentsPageCursor`. The method sits under `client.organization`, not under the `client.beta` namespace.

```ts
// client is an Anthropic TypeScript SDK client
client.organization.academy.enrollments.list({ ...params })
// GET /v1/organizations/academy/enrollments -> AcademyEnrollmentsPageCursor
```